**Our database has several tokens for one Claude sign-in user. Must I revoke each one to cut them off, or will any single token do it?**

One revocation request is enough, provided it carries the right token. A sign-in with the `offline_access` scope makes a sign-in connection between the person and your app. To end that connection along with all of its access and refresh tokens, send one of these as `token`:

- the connection's newest refresh token
- the access token that came with that refresh token

An arbitrary row from your table won't do. A token from before the person's latest sign-in with `offline_access` doesn't end the connection. These rules belong to signing in with Claude, a Beta Service whose behavior can change.